`GetVideoPipe()` on `IZoomVideoSDKUser` returns an `IZoomVideoSDKRawDataPipe*`, the raw data path of the Zoom Video SDK for Windows. Per the partner-built Zoom plugin in anthropics/knowledge-work-plugins, the pipe sits at Level 4 and the callback you supply, `IZoomVideoSDKRawDataPipeDelegate`, sits at Level 5, the deepest level of the hierarchy.

```
IZoomVideoSDKRawDataPipe
  subscribe(resolution, delegate)
  unSubscribe(delegate)
  getVideoStatus()
IZoomVideoSDKRawDataPipeDelegate
  onRawDataFrameReceived(YUVRawDataI420*)
  onRawDataStatusChanged(status)
```